Sending the requests too early weakens the protection for a paused agent's files on self-hosted Claude Managed Agents, because idle time can keep counting while the pause goes on. A session beyond its idle limit may lose `/workspace` shortly after the unpause. The right window opens when the agent's status shows `paused` and sits just before unpausing. In that window an administrator sends the no-change update session requests that reset idle time.